**One product, two sets of EFS rules**

A meeting app that pairs a fixed recap with an open chat faces different rules for each feature when it offers Enterprise Frontier Safeguards (EFS) on Claude Platform. Chat users direct Claude freely and get open-ended answers, so that offering is promptable, and EFS there reaches only eligible customers. The recap, whose instructions only the developer writes, is non-promptable if the product enforces that limit, and it can serve ineligible customers too, except those who store their own safety data and review their own Safety Cases. These differences come from the requirements for promptable and non-promptable offerings, which should be checked first for cloud platforms, including Claude Platform on AWS.